**Q: Where in the response does Anthropic say which EFS approval blocked a request? All I'm logging now is "400".**

Log `error.details.error_code`. When Anthropic refuses a request in a workspace with Enterprise Frontier Safeguards (EFS) on, the 400 response carries one of three approval codes in that field. In Python, with the response body parsed into a dictionary:

```python
EFS_APPROVAL_CODES = {
    "storage_not_approved",
    "human_review_exemption_not_approved",
    "access_transparency_not_approved",
}

def is_efs_approval_error(body):
    details = body.get("error", {}).get("details") or {}
    return details.get("error_code") in EFS_APPROVAL_CODES
```

Log the workspace alongside the code. If you offer EFS to your customers, your workspace without EFS can return `access_transparency_not_approved` too, so that code alone doesn't tell you that EFS was on for the request.